**Company defaults that yield to the customer's IT team**

Priya builds a desktop coding tool that her company ships to many client organizations. She wants her tool's own rules to apply each time it launches an agent, and her workaround has been writing a settings file to disk before every launch. She also wants a client's IT department to keep the final word.

The Claude Agent SDK for TypeScript covers this case with `Options.managedSettings`, added in version 0.2.118. It was designed for embedders, meaning developers who run the agent inside their own application. The option passes policy-tier settings to the spawned Claude Code CLI in memory, so Priya can drop the file-writing step. These settings are honored below IT-controlled managed sources. Priya's values therefore rank under whatever a client's administrators have put in place through their own managed sources.